A developer at a property management company gets a list of chores for the firm's .NET application: combine several lease attachments into one file, pull text out of signed agreements, correct a page here and there, and add a signature to finished packets.

All of these involve PDF files, and the DevExpress Office & PDF File API plugin in the Claude marketplace has a skill for them named `devexpress-office-file-api-pdf`. Its listing says it is for building .NET applications with the DevExpress PDF Document API, which creates, reads, edits, merges, signs and extracts content from PDF files programmatically. Merging covers the attachments, extraction covers the text, editing covers the corrections, and signing covers the packets. The plugin also has a separate skill, `devexpress-office-file-api-pdf-new`, for the new DevExpress.Docs.Pdf API.